A Makefile in a solar-panel monitoring project contains one sync line per Claude API resource file, and someone forgot to add the new memory store to it. The maintainer wants a single command that covers everything.

`ant apply` (`ant` CLI 1.30.0 or later) can take a directory instead of one file. The project looks like this:

```text
agents/reviewer.md
agents/lead.md
skills/pr-summary/SKILL.md
environments/cloud.yaml
memory_stores/review-notes.yaml
deployments/nightly.md
```

From the repository root, the maintainer runs:

```bash
ant apply .
```

That one call applies the agents, the skill, the environment, the memory store and the deployment. Where files refer to each other by relative path, the resources are created in dependency order with the real IDs filled in. Afterwards the lockfile, `claude-lock.json`, has an entry for every file in the project, and the maintainer commits it so later runs update the same resources.